The `financial-statements` skill, in the finance plugin of Anthropic's knowledge-work-plugins repository, opens its list of eight period-end adjustments with three items. Accruals record expenses incurred but not yet paid, such as AP (accounts payable), payroll and interest accruals. Deferrals adjust prepaid expenses, deferred revenue and deferred costs for the period. Depreciation and amortization is booked periodically from fixed asset and intangible schedules.